"Failure handling" is the inference hooks setting that determines what happens when an Enterprise organization's policy server gives Claude no allow or deny answer. It applies in three cases: the server can't be reached, the server returns an error, or the server doesn't answer in time. Under the default, the request goes ahead without a check. Blocking such requests is possible, but it requires changing the setting.